Now and then, a job board's importer throws a parse error on the location data that Claude returns for a posting. The code grabs the first content block and parses it without further checks, although the request already uses structured outputs, the Claude API feature that takes a JSON schema in `output_config.format`. Two rules apply when reading such a response. The JSON is in the last `text` block, and it should be read when `stop_reason`, the field that says why generation ended, is `end_turn`. With any other stop reason, such as `max_tokens`, the JSON can be missing or incomplete. Given the `response` object from the Python SDK's `client.messages.create`, the importer does this:

```python
import json

def read_json(response):
    if response.stop_reason != "end_turn":
        return None  # JSON can be missing or incomplete
    text_blocks = [block for block in response.content if block.type == "text"]
    return json.loads(text_blocks[-1].text)
```